Gabriela runs operations for a bike-share company. A cloud scheduled task in Claude Code published a page of station outages for her, and she forwarded the URL to a field supervisor, who replied that he couldn't see it.

The page is a Claude Code artifact, an interactive web page on claude.ai offered on Pro, Max, Ultra, Team, and Enterprise plans. A new artifact starts out private, whether it came from a session Gabriela was typing in or from a cloud scheduled task. She has to share it before someone else can view it.

To do that, she opens the artifact in her browser and uses the **Share** control in the page header. Her plan determines the audiences available: sharing within an organization requires Team or Enterprise, where an Owner also controls public sharing.